A customer who asks for the ability to revoke the key used for their Claude traffic needs to be the one holding it. If the platform that serves them holds the key instead, the ability rests with the platform. In both cases, revoking applies to the traffic that uses the key in question. Enterprise Frontier Safeguards (EFS) follows this rule, which is why a need to revoke is one reason for a platform to use a customer's own bucket and key.